# The two shapes of an `Artifact` result in the TypeScript Agent SDK

In the TypeScript Agent SDK, the `Artifact` tool can publish a page or list existing artifacts. Its output type, `ArtifactOutput`, is a union with one shape for each action.

**Publishing.** A publish result names the page's `url` along with the local `path` that was published. When the publish redeployed an artifact that already existed, `updated` is true. Any advisories raised at publish time arrive in `warnings`, an array of strings.

**Listing.** A list result has no single `url` or `path` at the top level. It holds an `artifacts` array, and every row has a `title` and a `url`, with optional `updatedAt` and `lastViewedAt`. If more artifacts exist than the requested limit, `truncated` is set.

**Scope.** A default listing carries neither `rel` nor `scope`. When the listing's scope is something other than `"mine"`, each row gains `rel`, which is `"mine"` for an artifact the user owns and `"shared"` for one shared with them. The output's `scope` field then records which non-default scope, `"shared"` or `"all"`, produced the rows.

**Counting.** The `total` field counts every artifact matching the listed scope, including those past `limit`. When `total_at_least` is set, `total` is a lower bound and more may exist. These two fields need Agent SDK v0.3.292 or later.

The `artifacts` key tells the shapes apart:

```typescript
function describe(output: ArtifactOutput): string {
  if ("artifacts" in output) {
    const more = output.truncated ? ", more exist" : "";
    return `${output.artifacts.length} listed${more}`;
  }
  const verb = output.updated ? "Redeployed" : "Published";
  return `${verb} ${output.path} at ${output.url}`;
}
```